The owner of an office cleaning company has ten minutes before her first job and wants to know which prospects are slipping.

She would open the Queue tab of the lightweight CRM, the four-tab record that Claude builds for owners with no CRM under the crm-autopilot skill in Anthropic's Small Business plugin. The Queue is a filtered view, not a separate data set. It shows every open deal that has no next step, along with every open deal whose next-step date is in the past. A quote with a follow-up date that passed last week would appear there, and so would a new lead with nothing planned. The skill describes the Queue as the tab the owner actually opens.